**Test plan: does the user see Claude's mid-task report?**

*Product:* a research assistant on the Claude Messages API with async tools. Slow calls receive a `tool_result` with `status: "running"` and finish later. Claude calls the wait tool, `wait`, when it can only wait for a result.

*Risk:* with two searches in flight, Claude can summarize the first and call `wait` for the second. The summary is then text before a tool call. On some models such text can be returned as a `thinking` block, and at the default `thinking.display` on those models the block is empty. An interface that renders only `text` blocks shows nothing.

**Test 1: setup.** Confirm that the first request's `tools` includes a tool that sends the user a message, alongside the wait tool. Anthropic's sample, `send_to_user`, isn't tied to one model. Confirm that the system prompt directs such reports to this tool and asks for ordinary text when no call is running.

**Test 2: staggered results.** Finish one search early. Record whether the report arrives through the messaging tool.

**Test 3: the miss.** Simulate a response in which Claude writes text and then calls `wait`. The messaging tool and the text that Anthropic recommends for answering a `wait` call make delivery more likely without ensuring it, so the application must cope with this response.

**Test 4: per model.** Repeat test 2 on each model in use. The recommended wait-answer text helps less on Claude Fable 5 than on the other models.

*Note for testers:* the affected models and settings are listed under "Progress updates between tool calls" on the Thinking docs page. "Progress update" there means Claude's own note. It does not mean the interim tool result that the application sends for an async call.